Priya has just joined a furniture retailer's mobile team and has been told to add customer support chat to the company's Android app using Zoom. She wants a short overview before she reads the full documentation, and she wants to know where that documentation lives.

The Zoom plugin, a Claude plugin for planning, building and debugging Zoom integrations, has both. It sits in the `partner-built` folder of the GitHub repository anthropics/knowledge-work-plugins. Its contact-center skill includes an Android reference map of the Zoom Contact Center Android SDK, at `partner-built/zoom-plugin/skills/contact-center/android/references/android-reference-map.md`. The map lists core types, listener types, enums, common methods and deprecation notes.

The map names one primary reference:

https://marketplacefront.zoom.us/sdk/contact/android/index.html

Priya can read the map to learn the names, then open that address for the detail behind each one.